**Yardi Virtuoso plugin for Claude: which tools?**

Five are listed on its Claude marketplace page:

```
rfm_connectai_create_work_order
rfm_connectai_search_work_orders
rfm_workorder_mark_work_order_as_complete
vn_mcpframework_get_autocomplete
vn_mcpframework_list_autocomplete_types
```

Three of the names begin with `rfm_` and refer to work orders: one mentions creating a work order, one searching work orders, and one marking a work order as complete. The remaining two begin with `vn_mcpframework_` and refer to autocomplete, one for getting it and one for listing its types. Note the prefixes when copying the names: the create and search tools use `rfm_connectai_`, while the tool for marking completion uses `rfm_workorder_`.